The Early Reachability Audit in the Claude Security plugin for Claude Code is not a bug-hunting stage, but it says what to do when a likely vulnerability turns up mid-audit. Claude is told to flag it immediately, treat the details as sensitive, and leave all reporting, coordinated disclosure included, to the user. Claude must also stop before contacting upstream, filing a report or publishing anything externally, since the user does this.